Google Cloud has two Claude offerings, and Anthropic is the data processor for only one of them. On that one, data is retained under the policy that governs the first-party Claude API, a customer can request zero data retention (ZDR), and HIPAA readiness for protected health information covers eligible features as far as the platform supports them. Its name is Claude Models on Google Cloud (Anthropic managed). The other offering, labeled Google managed, is partner-operated and is not covered by Anthropic's HIPAA readiness.